**Five mistaken beliefs about the advisor tool**

The advisor tool (beta, header `advisor-tool-2026-03-01`) on Claude Platform pairs an executor model, which performs the task, with a higher-intelligence advisor model, which offers strategic guidance. Several assumptions about it are wrong.

**"The executor writes a question for the advisor."** It does not. The executor's `server_tool_use` block has `name: "advisor"` and an empty `input`. The executor determines when the call happens, as with any other tool, and the server assembles what the advisor reads.

**"The advisor sees everything the executor considered."** The advisor's transcript holds your system prompt, the tool definitions, earlier turns and tool results, and the text the executor has written so far this turn. Thinking blocks are not something to count on, so a plan that exists only in the executor's thinking might never reach the advisor.

**"An advisor improves any application."** Three cases are a weaker fit. Single-turn Q&A has nothing to plan. A pure pass-through model picker already lets users set their own cost and quality tradeoff. A workload in which every turn needs the advisor model's full capability is also a poor match.

**"Setup is identical in every product."** A Messages API request lists a tool of type `advisor_20260301` in `tools`. A Managed Agents agent instead sets `advisor` in its `multiagent` block, and `max_uses` and `max_tokens` options do not exist there.

**"The advice is kept on the server afterward."** Advisor output is returned in the API response, and nothing is stored server-side once the response is done. The tool is eligible for zero data retention (ZDR), although restrictions apply to Covered Models.